Whether Claude for Government users get Chat, Cowork, Code, or Advanced file analysis in Claude Desktop is decided by Product availability on the portal's Config page. An administrator who wants Cowork switched off, for example, looks to that setting, since it is the one the app follows. Profile keys that toggle these products should therefore stay out of the device profile. Among them are `coworkTabEnabled`, `desktopHome`, and `chatAdvancedFileAnalysisEnabled`.